# Predict the upload: reading three Ruby calls to the Claude Files API

What `client.files.upload` sends depends on the kind of object passed as `file:`. The three calls below use the Anthropic Ruby SDK, version 1.64.0 or later, with `client` as an SDK client. Decide what each one uploads before reading its answer.

**Call A**

```ruby
require "pathname"

client.files.upload(
  file: Anthropic::FilePart.new(Pathname("report.pdf"), content_type: "application/pdf")
)
```

This uploads the PDF stored on disk. The `Pathname` marks the value as a location, and `require "pathname"` has to be loaded beforehand.

**Call B**

```ruby
client.files.upload(file: "report.pdf")
```

This uploads the text `report.pdf` and nothing more. The SDK takes a plain `String` to be the file's contents, so the document at that path is neither opened nor sent. Call A is the correction.

**Call C**

```ruby
content = "Ship the new build on Friday."

client.files.upload(
  file: Anthropic::FilePart.new(content, filename: "notes.txt", content_type: "text/plain")
)
```

This uploads the sentence held in `content`. The data is already in memory, so the call supplies a `filename:` and a `content_type:` along with it.

**What the three have in common**

Calls A and C both rely on `Anthropic::FilePart`, the class that wraps whatever is being uploaded. Its first argument is either a `Pathname`, for a file on disk, or the in-memory content. Call B skips both the wrapper and the `Pathname`, which is how a path ends up as the data.